The Platform Zero Data Retention terms are the terms a company accepts before it gets Anthropic's eligibility list for zero data retention (ZDR) on Claude Platform. Accepting them doesn't, by itself, alter workspace retention. If the organization has no Legacy ZDR, its workspaces have standard data retention both before and after acceptance. Such a company should ask its Anthropic account team about getting Legacy ZDR before it separates eligible end customers' traffic from the rest.